**Answering approval requests without opening each job**

Farah runs operations for a small logistics firm and has Claude working on several jobs at once. She has been clicking into each one just to check whether it is stuck waiting for her permission.

In a Cowork project, she can stay in the project view. When a thread, which carries one of those jobs, needs her approval, its card in the project says what Claude wants to do, and she can answer there. Threads exist when the organization deploys Claude Desktop with its own model provider and has turned on the project coordinator.

A few requests open the task first, because only the task's own card shows everything that she would be allowing. One example is a request for an artifact that can use her connectors without asking.